Capturing object-level activity in your customer-owned storage bucket on Amazon S3 (Enterprise Frontier Safeguards, beta) takes an extra step and costs money. An object being read, written, or deleted never shows up in AWS CloudTrail **Event history**, because such operations count as S3 data events. The setting that makes CloudTrail record them, billed by AWS and enabled for your bucket, is data event logging.